**First time defining my own tool for Claude Managed Agents. What does the declaration look like in Python?**

It is a dictionary in the `tools` list that you pass to `client.beta.agents.create`. In Claude Managed Agents (beta), a custom tool entry has `"type": "custom"`, a `name`, a `description` and an `input_schema`, which is a JSON Schema describing the arguments:

```python
from anthropic import Anthropic

client = Anthropic()

agent = client.beta.agents.create(
    name="weather-agent",
    model="claude-opus-5-6",
    system="You are a concise weather assistant.",
    tools=[
        {
            "type": "custom",
            "name": "get_weather",
            "description": "Get the current weather for a city.",
            "input_schema": {
                "type": "object",
                "properties": {"city": {"type": "string"}},
                "required": ["city"],
            },
        }
    ],
)
```

This schema defines one required string argument, `city`. The function itself runs in your process: your client handles `agent.custom_tool_use` events and replies with `user.custom_tool_result`.